Automatic summarization of older context at a token threshold is offered in beta on Microsoft Foundry, on Claude Models on Google Cloud in both its Anthropic managed and Google managed forms, on Claude Platform on AWS, on Amazon Bedrock including bedrock-runtime, and on the Claude API. The feature is named threshold compaction, and its beta header is `compact-2026-01-12`. A Python SDK call to `client.beta.messages.create` passes that value as `betas=["compact-2026-01-12"]`.